**One hour at most, in memory only**

In-memory storage, encryption with a key the server manages, no writes to durable storage, and deletion at most 1 hour after last use: these are the terms under which the Claude API retains a conversation sent with the `thread` field on `POST /v1/messages`. Such storage is short-lived and best-effort, so applications keep their own copy of the history for replay. The stored object is called a message thread, and the beta header for it is `message-threads-2026-08-12`.